Pre-promo demand is all a rolling mean captures, which makes it an insufficient basis for ordering ahead of a promotion. A better guide is a historical analog: the same SKU under a comparable promo within the last 12 months, whose uplift can be reused. Lacking one, the forecasting subagent is supposed to return `flags: ["promo_uplift_uncertain"]` together with a confidence well below 0.6. These rules come from the `forecasting` skill in the StockPilot workshop, which identifies promos as the most frequent reason for ordering too little.